**Do I have to rewire everything after a rotation?**

*Q: Our Compliance API feed shows `ccr_agent_proxy_credential_rotated`. I figured rotating keeps the same ID and just swaps the secret. Now there's a different ID, so are the things using the old credential broken?*

They aren't. This activity, returned by `GET /v1/compliance/activities`, records that a Claude Code agent proxy credential's secret material was replaced. That is the secret the agent proxy injects into requests Claude Code sessions send to approved external services.

The ID does change: the replacement lives under a new credential identifier. It keeps the same name, the same agent proxy profile and the same allowed hosts, and everything that referenced the old credential now uses the replacement.